Aiming a Claude-based assistant at a single profession does not, on its own, make it non-promptable. If the people using it can put any question to it and read Claude's answers as written, it matches what Claude Platform lists as a general-purpose assistant. Of the platform's two offering classifications, promptable and non-promptable, this product takes promptable, because the class follows from the abilities that end customers have.